# Code review: display helpers for a chat host

The pull request below belongs to an app on the Claude Agent SDK for TypeScript 0.3.346.

```ts
function rewindReason(errorText: string): string {
  const prefix = 'Failed to rewind: ';
  return errorText.startsWith(prefix) ? errorText.slice(prefix.length) : 'Unknown error';
}

function notebookLabel(cells: unknown[]): string {
  return `Whole notebook: ${cells.length} cells`;
}
```

**`rewindReason`: change required.** Version 0.3.337 removed that prefix, and a failed `rewindFiles()` now gives the reason alone. As written, the helper would replace a bare reason with "Unknown error". Return the text as it is.

**`notebookLabel`: change required.** The Read tool's notebook output doesn't always hold the whole notebook. Version 0.3.346 added an optional `part` field, with `firstCell` and `totalCells`, which is set when `cells` has only some of it. Check `part` before calling the result complete.

**Suggestion for the file viewer.** The same release added an optional `notText` field to Read's file output. It says why Edit and Write would refuse the file, which is worth showing beside the file name.

**Suggestion for the command menu.** In 0.3.346 the order of `supportedCommands()` and of `slash_commands` in the init message changed. Among Claude Code's own commands, the most used, such as `/compact`, come first, so keeping the delivered order puts them near the top.

**Missing case in the tool timeline.** When Claude writes tool calls after `AskUserQuestion` in one reply, 0.3.345 lets only read-only tools start before the answer. Calls that haven't started get a skipped result once the question is answered, and the timeline needs a state for them.